**When an MCP server asks for user input in the TypeScript Agent SDK**

An MCP server can request input from the user, which is called elicitation. In the TypeScript Agent SDK, hooks get the first chance at such a request. If none handles it and the application registered no handler, the request is declined automatically. To answer these requests, provide a function that receives an `ElicitationRequest` plus an object with an `AbortSignal`, returns a `Promise<ElicitationResult>`, and is passed as the `query()` option `onElicitation`.

```typescript
// handler: (request: ElicitationRequest, options: { signal: AbortSignal }) => Promise<ElicitationResult>
const options = { onElicitation: handler };
```